`beta.messages.parse()`, `beta.messages.stream()` and `beta.messages.tool_runner()` used to emit a `DeprecationWarning` in 0.x of the Anthropic Python SDK when a class was passed as `output_format=`. In v1 that warning is gone. A class, such as `Order` in the example, is now the only form of `output_format=` that these three helpers take, and schema dicts go through `output_config`.

```python
client.beta.messages.parse(..., output_format=Order)  # no DeprecationWarning in v1
```